**Q: I'm building on Managed Agents. Should my MCP server's token go into the agent definition, next to the server itself?**

No. In Claude's Managed Agents, you declare the Model Context Protocol (MCP) servers on the agent, but the credentials come from somewhere else. Each session supplies them by referencing a vault, so secrets stay out of the agent definition.

The Messages API works differently. With its MCP connector (beta), every request carries the setup: you pass `mcp_servers` along with a matching `mcp_toolset` in `tools` each time you call.

| Product | How MCP servers are supplied |
| --- | --- |
| Messages API | `mcp_servers` plus `mcp_toolset` on each request |
| Managed Agents | Declared on the agent, with credentials from a vault that each session references |